**Listing an MCP server in the MCP Registry**

A developer who wants a Model Context Protocol (MCP) server to appear in the MCP Registry does the publishing from the command line. Published data may be reset and behavior may change in breaking ways until general availability, because the Registry is still a preview. Bugs and other issues go to https://github.com/modelcontextprotocol/registry/issues. The official CLI tool that performs the publishing is named `mcp-publisher`.